Diego is migrating a database with Claude Code, following a plan that Claude wrote in plan mode. The conversation has grown long, and he has copied the plan and the project's instructions into a notes app in case they vanish when the history is shortened.

That backup isn't needed. Compaction is the step in which Claude Code summarizes the conversation history to fit the context window, and several things come through it intact. The system prompt and the output style both still apply. The project-root CLAUDE.md, unscoped rules (rules without `paths:` frontmatter), auto memory and the plan from plan mode are reloaded from disk.

Diego can run `/compact` and carry on with the migration. The exception to watch is rules with `paths:` frontmatter and CLAUDE.md files in subdirectories, which Claude Code reloads only on demand.